**Organization switches in the Anthropic Terraform provider: two outcomes**

An organization switch can play out in two ways for resources that the Anthropic Terraform provider already manages. In one, the provider halts and reports `Resource belongs to another organization`. In the other, the plan proposes to create a resource again. Applying such a plan has a side effect: the original resource remains, but Terraform is no longer managing it. The error is therefore possible after a switch but not guaranteed.